After checking which devices she was signed in on, a tenant administrator needed to return to her administrative work and started pressing the browser's back button repeatedly. The Claude for Government web portal has a direct route. In the Account portal, the part of the web portal where each person views their own details, the footer at the bottom of every page includes a **Switch to admin view** link for organization owners and tenant administrators. Selecting it takes her back to the administrative area. The link sits in the same footer as her email address and the **Sign out** button. Regular users with no administrative role see only the Account portal, so this link applies to owners and tenant administrators.